A contract-management dashboard stores each summary in a plain text column. Its developer calls `claude-opus-5-6` with the Anthropic Python SDK and tries saving `response.content` directly, only to find a sequence of content blocks where a string was expected.

Each block in a Messages API response has a `type`. Anthropic's legal summarization example gets the summary by selecting the first block whose type is `"text"` and reading its `text`:

```python
client = anthropic.Anthropic()

response = client.messages.create(
    model="claude-opus-5-6",
    max_tokens=16000,
    messages=[
        {"role": "user", "content": prompt},
    ],
)

summary = next(block.text for block in response.content if block.type == "text")
```

In this code, `prompt` is the string holding the summarization instructions and the contract text. The generator expression filters `response.content` by type, and `next()` returns the first match, so the selection rests on a block's type and not on its position. The resulting `summary` is what goes into the dashboard's column.